**Claude Opus 5.6 as a Covered Model on Amazon Bedrock**

Claude Opus 5.6 is the Opus model that Claude Code uses by default on Amazon Bedrock in AWS regions that offer it. It is classed as a Covered Model, which brings a data retention requirement: on Amazon Bedrock it runs only in a data retention mode that keeps prompts and responses. The one exception is an AWS account that Anthropic or AWS has confirmed can use Opus 5.6 with zero data retention.